"Where did Anthropic write up how well Claude Sonnet 3.7 performs, and what it found on safety?" asks a developer who is comparing the models her board game rules assistant has used. She tried typing an address with the words in the order of the model's name, "sonnet" and then "3-7", but she was only guessing.

The document she wants is the Claude Sonnet 3.7 System Card, a system card being Anthropic's document about a particular Claude model or group of models. This one gives performance and safety details for Claude Sonnet 3.7. Its address reverses the order used in the title: the version number comes first, spelled `claude-3-7-sonnet`. The full link is https://www.anthropic.com/claude-3-7-sonnet-system-card. She can also reach it from the Claude Platform "Model cards" page at https://platform.claude.com/docs/en/resources/overview, which lists it under its title.